Step 9.10 of the fictional Acme Insurance manual in the desk_agent eval (anthropics/claude-cookbooks) is a verdict table where the first applicable row wins. DENY, reporting 0, applies if the coverage and exclusion checks in 9.1, 9.2 or 9.3 end the claim. FRAUD (SIU referral, no payment, report 0) follows for a fraud score of 6 or more or any 5.2 mandatory trigger. SUPERVISOR covers a score of 3 to 5, then gross indemnity above the handling adjuster's indemnity authority (6.1). Otherwise the verdict is APPROVE. SUPERVISOR and APPROVE report the amount payable, and $0 payable is still one of those two, not DENY.